**Q: So what happens in Anthropic's prior authorization skill if someone mistypes the doctor's NPI, or the provider turns out to be inactive? Does the whole review stop?**

The user decides. When a provider NPI is not found or is inactive, the anthropics/healthcare prior-auth skill tells Claude to display an error and offer three options: provide a corrected NPI and retry validation, continue, or abort the review. If the user continues, or if verification fails, the skill must store `provider_verified = False`. That affects the outcome. Under `rubric.md`, the file holding the skill's decision logic, a request without a verified provider results in PENDING status with a request for credentialing documentation.